Darius leads customer support for a software company. His team's agent should draw on the company's own documentation site when it looks things up online, and on nothing else.

The `allowed_domains` attribute handles this. It is a List of String in the `web_fetch` config of `anthropic_beta_bedrock_agent`, the Anthropic Terraform provider's resource for a Managed Agents agent on Amazon Bedrock (the provider is in public beta). With the list set, the tool fetches only URLs whose host is one of the listed domains or a subdomain of one. Listing `docs.example.com` therefore also covers its subdomains. One restriction applies: `allowed_domains` cannot be combined with `blocked_domains`, the list of hosts never to fetch, so Darius leaves that attribute out.

```terraform
tools = [{
  agent_toolset_20260401 = {
    configs = [{
      web_fetch = { allowed_domains = ["docs.example.com"] }
    }]
  }
}]
```